An indie game developer streams character dialogue from Claude in Ruby. When a player skips a scene, she wants the reply to stop at once, and she wonders whether leaving her loop early keeps the connection running.

In the Anthropic Ruby SDK, `client.messages.stream` returns a `MessageStream`, and the HTTP stream behind it ends in three ways. It is cancelled when the events of the `MessageStream` are exhausted. It is also cancelled when the code calls `break` while consuming the stream. Finally, `stream.close` closes it prematurely and aborts the request.

```ruby
stream.each do |event|
  break if player_skipped?   # her own method; break cancels the HTTP stream
  case event
  when Anthropic::Streaming::TextEvent
    print(event.text)
  end
end
```

Her early exit therefore already cancels the stream. Where she wants to end the request explicitly instead of breaking out of a loop, she calls `stream.close`.